Dana, a data analyst, asks Claude in Slack to stop replying to untagged messages in her channel, and Claude declines, because the channel's settings are locked.

Claude Tag's **How Claude participates** setting can be changed in three places: by asking Claude in Slack, on the channel's Configure page (the **Configure** link in the footer of any Claude reply), or by an Owner or a Claude Tag admin in Claude Tag admin settings at https://claude.ai/admin-settings/claude-tag. All three change the same setting.

When an Owner or a Claude Tag admin has set **Channel member edits** to **Block**, Claude declines requests in Slack, and channel members can't change the setting on the Configure page either. Dana should ask an Owner or a Claude Tag admin to make the change in Claude Tag admin settings. A channel manager can also still change it on the Configure page of a channel assigned to them.